**How many people used a plugin, and what a dash means**

To learn how many different people in a Claude Team or Enterprise organization used a given plugin or skill over the past 30 days, open **Organization settings** and go to the **Inventory** tab or the **Plugins** page. The head count appears under **Users (30d)**, where each person is counted once. Some rows show a dash in place of a number. Read that as missing data for the item, since a dash isn't evidence of zero use.